The `read:compliance_user_data` scope covers more than conversations. On a Compliance Access Key, which Claude Enterprise organizations use to call the Compliance API, it grants read access to:

- user chats and messages
- files
- projects
- session metadata and transcripts
- organization users
- user preferences
- group members

You select the scope when you create the key.